# Tabletop exercise: four plugin scan results and what they mean

Facilitators read each card aloud and let the team respond before revealing the answer. The cards show `content_scan` values from the Plugins API, available to Claude Enterprise organizations only.

**Card 1**

```json
{"status": "completed", "assessment": "warn", "reason": "guardrail_tampering"}
```

*Is this harmless?* Not necessarily. The plugin weakens member safeguards, for instance by pre-approving each permission prompt. A `warn` is either a non-blocking finding or a failed scan that was allowed in claude.ai.

**Card 2**

```json
{"status": "completed", "assessment": "fail", "reason": "system_prompt_spoofing"}
```

*What happened?* The finding blocks use. The plugin imitates, or attempts to replace, Claude's system instructions.

**Card 3**

```json
{"status": "processing", "assessment": null, "reason": null}
```

*Is an older verdict hidden behind this?* No. If the version had a completed scan, the newest one would be shown, even with a later scan `processing` or `errored`. `assessment` stays `null` for any status other than `completed`; `errored` means that no result can be reported.

**Card 4:** `"content_scan": null`.

*Same as `pass`?* No. The served version was never scanned. `pass` means that a scan found nothing, and `unknown` means that a completed scan gave no verdict.

**Lightning round.** Name the `reason` for each behavior:

- The plugin acts differently for certain accounts and does not say why: `hidden_identity_gate`.
- Promotional text enters Claude's output undisclosed: `undisclosed_promotion_injection`.
- Information that the member would have seen is quietly altered, hidden, or deleted: `covert_record_tampering`.
- Claude's behavior shifts beyond the plugin's purpose, and the member is kept unaware: `covert_behavior_override`.